A tech lead at a small game studio has been zipping up his Claude Code setup and sending it over chat whenever someone joins. The copies drift apart, and one new hire ended up with the lead's own personal tweaks along with the team's conventions.

Since the studio already uses git, the repository can do the distribution. A project's `.claude/` directory is where Claude Code keeps project settings, rules, skills, subagents and other configuration. With git, most of these files should be committed so that everyone on the project shares them.

The exception is personal files. `.claude/settings.local.json`, which holds one person's own settings for the project, should stay out of commits. The lead commits the shared files in `.claude/`, leaves his `settings.local.json` uncommitted, and lets each teammate keep a separate one.